An engineer at a small startup wants to change how a Model Context Protocol (MCP) feature works. A colleague tells her that getting the top maintainers to back the idea personally would be a shortcut past the usual scrutiny.

There is no such shortcut. A Specification Enhancement Proposal (SEP), MCP's design document for a feature or process, gets sponsorship in one of two ways. The working group whose scope the SEP falls in can sponsor it by approving it through that group's decision-making process, or the Core Maintainers can sponsor it. Both paths end in the same review and the same acceptance requirements. Core Maintainer sponsorship is also the exception, so the engineer should take her proposal to the working group that covers its area.